Checking that HTTP headers match the request body is not left to the MCP server alone; the client has to validate it as well. The check matters because a load balancer might route on a header value while the server executes from the body, and the two could disagree, as with `Mcp-Name: foo` beside `"params": {"name": "bar"}`. Validation by both sides is one of the implementation requirements in SEP-2243, the Streamable HTTP header standardization proposal created on 2026-02-04.